Four questions are answered in order by a scope string like `meeting:write:invite_links:admin`: which API category is involved (meeting, user, recording), which operation is allowed (read, write, delete), which specific data type it touches (meeting, participant, invite_links), and how wide the access runs (user, admin, account). The Zoom plugin in the anthropics/knowledge-work-plugins repository names these parts service, action, data_claim and access_level. Together they make up Zoom's Granular OAuth scope format, `{service}:{action}:{data_claim}:{access_level}`.